The "Complete Plugin" sample is a `plugin.json` manifest in the manifest reference of the plugin-structure skill, part of the plugin-dev plugin in anthropics/claude-plugins-official. It shows a full Claude Code plugin configuration with all features, using an invented plugin called "enterprise-devops". Metadata fields and component path fields appear together in one file:

```json
{
  "name": "enterprise-devops",
  "version": "2.3.1",
  "description": "Comprehensive DevOps automation for enterprise CI/CD pipelines",
  "author": {
    "name": "DevOps Team",
    "email": "devops@company.com",
    "url": "https://company.com/devops"
  },
  "homepage": "https://docs.company.com/plugins/devops",
  "repository": {
    "type": "git",
    "url": "https://github.com/company/devops-plugin.git"
  },
  "license": "Apache-2.0",
  "keywords": [
    "devops",
    "ci-cd",
    "automation",
    "kubernetes",
    "docker",
    "deployment"
  ],
  "commands": [
    "./commands",
    "./admin-commands"
  ],
  "agents": "./specialized-agents",
  "hooks": "./config/hooks.json",
  "mcpServers": "./.mcp.json"
}
```